**What order should I set up roles and groups in?**

*We have groups by department in Claude Enterprise and want each one to get different features. What's the usual sequence?*

Custom roles, which are sets of permissions for features, are meant to be used together with groups. The typical workflow on a Claude Enterprise plan has three steps:

1. Create the custom roles you need.
2. Assign those roles to groups.
3. Set each member's role to "Custom."

After the third step, a member's access is governed entirely by the custom roles assigned to the groups they belong to. Skipping it leaves the roles without effect for that person, because custom roles reach only members set to "Custom."